A Claude Cowork prompt should name the additional specifics or nuances Claude needs to get the job done, especially ones that come from the user's own expertise and that Claude might not see. An example is: "I want to see base, best, and worst case scenarios that also account for the 3 new locations we opened in Q3 last year." That sentence directs Claude on the type of output wanted and supplies a key insight the user holds.